**We plan to store vault credentials of type `environment_variable` on self-hosted Claude Managed Agents, but we'd rather leave the egress gateway off for now. Is there a vault-only toggle?**

Those two things hang on the same switch. `egress.gateway_enabled` (environment variable `CMA_EGRESS__GATEWAY_ENABLED`) decides whether the server works with the egress gateway, and it also decides whether the server accepts `environment_variable` vault credentials. Its default is `false`, so a server you haven't changed accepts none of them.

To use that credential type, set `egress.gateway_enabled: true`. Doing so makes three more settings required: `egress.gateway_key_file`, `egress.ca_cert_file`, and `egress.gateway_proxy_address`. Restart your servers after editing the settings file and confirm that they started.